The lead of a real-estate listing assistant built on Claude wonders whether it is worth making her optimizing agent write down forecasts before each experiment. It looks like paperwork added to a cost-cutting project.

The forecasts have a working purpose. In a Claude cost-reduction search, each proposal states 80% intervals on score and cost for every cell, meaning every configuration tested. It also names falsifiers, which are outcomes that would show a lever is dead. Each round then becomes a correction of the optimizer's own predictions.

One measured search shows the effect. Both round-2 cells landed just below the optimizer's intervals. It said so and re-centered its estimates. The falsifier it registered for round 3 is what cleanly caught that the prompt lever gave no win. She can ask the same of her agent: predict, compare, acknowledge misses and adjust the next intervals.